**Q: How much time do Claude Skills actually save on financial documents?**

According to the Claude Cookbook notebook "Claude Skills for financial applications" (October 15, 2025), Skills dramatically simplify financial document creation, so work that would take hours manually takes minutes. The Skills in question are Claude's Excel, PowerPoint and PDF Skills, called from the Anthropic Python SDK with the model `claude-sonnet-5-5`.

One concrete figure supports the scale of that claim. The notebook's automated reporting pipeline, which produces an Excel analysis, a PowerPoint summary and a PDF report, has a total expected time of 2-3 minutes. To understand generation times for your own documents, the notebook suggests experimenting with complexity.